**Keeping Claude out of a few programs**

Kenji administers Claude for a video studio. Editors let Claude operate their screens, and he keeps it away from the rendering software so that long jobs run undisturbed. He suspects a colleague emptied that list.

The list is the organization's denied apps list for computer use, the feature that lets Claude see the screen and use the mouse and keyboard. While in use, it names the apps on members' computers that Claude cannot ask to use. The Compliance API activity feed (`GET /v1/compliance/activities`) records edits as `claude_computer_use_denied_apps_changed` (`ClaudeComputerUseDeniedAppsChanged`) in a `ClaudeOrganizationSettingsUpdated` activity's `updates`.

Both values count app IDs. `current_value` is always set, and 0 means the list was cleared. For `previous_value`, 0 means the organization had no list, while null means the stored list could not be read. An entry going from 4 to 0 confirms Kenji's suspicion.